Prompt caching can be applied to the tools of a remote Model Context Protocol (MCP) server by placing a cache breakpoint on the toolset that configures them. In the Claude Messages API, where the MCP connector is in beta, each server has exactly one `mcp_toolset` in the request's `tools` array. The breakpoint is configured with that toolset's `cache_control` object, which a request is free to leave out.